**I assumed a key with `write:claude_tag` can always add a repo to a Bundle. True?**

Not always. The `write:claude_tag` scope on an Enterprise Admin API key is what you need to change a Claude Tag Bundle's GitHub repository lists, but some organizations still can't add repositories. These are called organizations with restricted changes, and they include organizations that store data outside the US. The restriction also applies to one kind of removal: if an `owner/*` entry such as `acme-labs/*` covers a repository you want to drop, you replace that entry with the repositories to keep. That replacement counts as adding them, so these organizations can't do it. The Claude Tag API is in beta and is available to Claude Enterprise organizations only.